A school or district is not billed for going over its usage limits unless its administrators have opted in, because Anthropic leaves overage billing off by default. The limits themselves cost nothing and are the same ones that apply to individual teacher accounts. Both rules belong to the U.S. K-12 school and district offering of Claude for Teachers.